To keep working month after month, a skill has to separate what stays constant from what changes. The sequence, the sources and the rules are fixed, while the month, the carrier and the counts vary. A good instruction reads:

```
Pull the current month's carrier commission file from the statement email.
Match every line against policies booked in the CRM for that period.
```

A version tied to a single run returns nonsense the following month, and the owner abandons it. The build-agent skill's `gotchas.md`, in Anthropic's Small Business plugin, calls that mistake hardcoding the example.